**Briefing: organizations working with Anthropic on small business AI**

**Context.** When Anthropic announced the fall release of Claude for Small Business, it also named outside organizations of two kinds: groups that support owners and entrepreneurs, and firms that provide consulting or system integration.

**Stated rationale.** Anthropic says it believes AI adoption among small businesses could have significant public benefit through economic growth and employment. It gives this belief as the reason its Beneficial Deployments team works with organizations that support small business owners and entrepreneurs.

**Community partnerships.** Three were announced.

- Goldman Sachs 10,000 Small Businesses provides practical education for owners and, according to Anthropic, has helped more than 19,000 entrepreneurs across the United States grow their businesses and create jobs. Anthropic and the program are together creating a new learning series on applied AI for small businesses.
- IncuVersity is a new program from The DO, with Anthropic as a founding partner. Its aim is to help 20,000 early-career entrepreneurs build businesses with Claude over the coming years.
- Echoing Green backs early-stage social entrepreneurs around the world. Anthropic is partnering with it as it incorporates Claude into its new AI-focused programming.

**Consulting partners and system integrators.** Separately, Anthropic said it had begun identifying firms in the Claude Partner Network that focus on small and medium businesses (SMBs). The first eleven were A.team, AnswerRocket, Bold Tech, Caylent, First Line Software, Grid Dynamics, LightCI, Loka, Praecipio, Rosetree Solutions, and The Agile Monkeys. Anthropic said it planned to add more.